**Q: I'd like to test audio by itself, or video by itself, with the Zoom Probe SDK. Are there separate calls for each?**

There are, and the probe-sdk skill in the Zoom plugin for Claude (a partner-built plugin in the anthropics/knowledge-work-plugins repository) calls them targeted diagnostics. They form the third step of the Probe SDK lifecycle, after permissions and devices and before comprehensive diagnostics.

```js
diagnoseAudio(inputConstraints, outputConstraints, duration)
diagnoseVideo(constraints, { rendererType, target })
```

The audio call takes three arguments: input constraints, output constraints and a duration. The video call takes two: a set of constraints, and an object that holds `rendererType` and `target`. The skill's architecture model lists the renderer path as a video tag, WebGL, WebGL2 or WebGPU.